Onboarding a new microservice at a grocery-delivery company means running a script that sends just that one repository's name to give Claude write access. After the first run, Claude's list held one entry, and the others were gone.

Update Bundle Repositories in the Claude Tag API, a beta for Claude Enterprise organizations only, replaces any list it receives and never appends. It removes every entry left out of a list that is sent, including entries a person added in claude.ai. Order, letter case and repeats are ignored. A list omitted from the JSON body doesn't change, so the Bundle's read-only list survived.

The script should call Get Bundle Repositories, merge the entries to keep with the new one, and send the full result:

```json
{"repositories": ["acme/cart", "acme/routing", "acme/substitutions"]}
```